A veterinary-supplies wholesaler has hard-coded one model name in a script that loops over tool calls. The developer wants to drop that home-made loop, and first needs to know whether the model can come along.

Claude Managed Agents (beta) runs the agent loop on Anthropic's servers. The developer should look for the model's exact identifier among the supported ones:

- Sonnet: `claude-sonnet-5-6`, `claude-sonnet-5-5`, `claude-sonnet-5`, `claude-sonnet-4-6`
- Haiku: `claude-haiku-5-5`, `claude-haiku-4-5-20251001`
- Opus: `claude-opus-5-6`, `claude-opus-5-5`, `claude-opus-5`, `claude-opus-4-8`, `claude-opus-4-7`, `claude-opus-4-6`, `claude-opus-4-5-20251101`
- Fable: `claude-fable-5-2`, `claude-fable-5-1`, `claude-fable-5`
- Mythos: `claude-mythos-5-2`, `claude-mythos-5-1`, `claude-mythos-5`, `claude-mythos-preview`

That makes twenty models. A script on `claude-sonnet-4-6` can keep its model. Two identifiers carry a date suffix, `claude-haiku-4-5-20251001` and `claude-opus-4-5-20251101`, so the developer copies those in full.